`evaluated_permission` is the event field to check before running a custom tool in Claude Managed Agents, meaning a tool that the client runs and whose result it sends back to the session. A value of `ask` requires a confirmation first, and the tool is run only after that. A value of `deny` means that the client never runs the tool and never answers the call. The check comes ahead of execution and ahead of sending a result, which in the Anthropic Java SDK goes through `client.beta().sessions().events().send(...)`.